A data engineer maintains an analytics tool that loads a large catalog before it is ready. It reaches analysts as a managed MCP server, meaning an administrator lists it in Claude Desktop's `managedMcpServers` configuration. On older laptops the slow launch means Claude Desktop needs to wait longer for it.

The setting that governs this wait is `managedMcpServers[].startupTimeoutSec`, an integer subfield added in Claude Desktop v1.19367.0 (2026-07-07). It is the maximum wait in seconds for the server to start and list its tools, so the value has to cover both steps, not only the process launch.

Because it belongs to a single entry, the engineer can lengthen it for the analytics server alone. She times a slow start and adds a value with some margin:

```json
"startupTimeoutSec": 90
```